A game studio has programmers on Macs, Linux workstations and Windows PCs. Its lead, Tomás, wants all of them to get a remote build machine in Claude Desktop by running the studio's provisioning program, and he needs to know what each computer must have first.

The setting for this is `sshHostCommands`, which makes Desktop run a command and connect over SSH to the host that the command prints. Its requirements differ by platform:

- **macOS or Linux**: Claude Desktop v3.6556.0 or later.
- **Windows**: Claude Desktop v4.16336.0 or later. Desktop also has to connect through the OpenSSH client, and the entry's `command` must start with the program's full path instead of its bare name.

On every platform, the person must be signed in to Desktop with a Claude account. Tomás should therefore check versions separately for the Windows group and write their command with the full path.